The `verdicts` list adds per-message judgments to a Safety Case response in Anthropic's Safety Cases API (beta). It is optional, and the case-wide `determination` stays required. An entry has three parts: the message's `item_id`, a `determination`, and a `policy_category`, as in this example:

```json
{
  "item_id": "msg_01XFDUDYJgAACzvnptvVoYEL",
  "determination": "no_violation",
  "policy_category": null
}
```

`policy_category` may be a category or `null`, and it is always `null` when the entry's determination is `no_violation`.